**Notes for a Java developer reading Managed Agents events**

The Java SDK spells several Claude Managed Agents (beta) names differently from the wire format. These notes follow one stream connection through four situations.

*Turning on previews.* Event deltas are previews of events that are still being generated. The server emits them only on connections that opt in, and both session-level and per-thread streams can do so. The parameter `event_deltas` is `eventDeltas` in Java.

*Assembling a preview.* When `event_start` arrives, note the `type` and `id` it announces for the upcoming event and open a buffer under that ID. Each `event_delta` that follows has incremental content and identifies its event by `eventId` (`event_id` on the wire). Treat the buffer as temporary display state: both preview types live only on the stream and never enter the session's event history. Their names also skip the `{domain}.{action}` pattern that persisted events use.

*Counting tokens.* One model inference call begins at `span.model_request_start` and completes at `span.model_request_end`. The token counts are on the second event, in `modelUsage` (`model_usage` on the wire).

*Handling a workflow error.* If the agent has dynamic workflows turned on, the session's stream can deliver `workflow_run.error`. It has two meanings: an error of an existing run, or a start that the server refused. Read `error` in both cases, then check `workflowRunId`. It is `Optional.empty()` when no run was created, so looking up a run without testing the optional first fails on exactly those events.